**Q: Our agents use `claude-haiku-4-5-20251001` and `claude-sonnet-4-6`. Can they have Claude Managed Agents memory stores, and what else is supported if we change models?**

Both are supported. Memory stores, the beta feature that carries information across sessions, work with these models:

- **Haiku:** `claude-haiku-5-5`, `claude-haiku-4-5-20251001`
- **Sonnet:** `claude-sonnet-5-6`, `claude-sonnet-5-5`, `claude-sonnet-5`, `claude-sonnet-4-6`
- **Opus:** `claude-opus-5-6`, `claude-opus-5-5`, `claude-opus-5`, `claude-opus-4-8`, `claude-opus-4-7`, `claude-opus-4-6`, `claude-opus-4-5-20251101`
- **Fable:** `claude-fable-5-2`, `claude-fable-5-1`, `claude-fable-5`
- **Mythos:** `claude-mythos-5-2`, `claude-mythos-5-1`, `claude-mythos-5`, `claude-mythos-preview`

Any model ID on this list can be paired with a memory store, so check your target ID against it before you switch.